**Federated Claude API calls broke after a cluster upgrade**

Pods that exchanged tokens without trouble can start failing with a signature error following a Kubernetes cluster upgrade, the typical occasion for the rare rotation of the service account signing key. If the Workload Identity Federation issuer stores its keys in `inline` mode, Anthropic still holds the old set until the operator pushes the new one. Running `kubectl get --raw /openid/v1/jwks` retrieves the current keys, which then replace those on the federation issuer. The condition is a JWKS key mismatch, and no other cause on the Kubernetes side fails exchanges as often.